**How to review a lead-enrichment skill for connector neutrality**

These steps apply the connector-neutrality file of Anthropic's small-business plugin to a skill that enriches sales leads. The file's rule is that connectors in one category are peers, with none ranked above another.

1. **Check the categories it touches.** Lead data and enrichment has two peers, Apollo and Clay. The CRM peers are HubSpot, Monday.com, Salesforce and Zoho CRM. If the skill also uses mail, the peers are Gmail and Microsoft 365. For files they are Google Drive and Microsoft 365. Calendar lists Google Calendar, and support lists Zoho Desk.

2. **Find the spending question.** A lead-data connector charges credits for each enriched row. The skill must name the number of rows and ask before it enriches, once per run. This is an approval gate and implies no ranking of Apollo or Clay.

3. **Test any matching on tool names.** Cowork can register one product twice, once under the plugin and once on the owner's account, and the tool prefixes differ. A plugin-scoped tool is named `mcp__plugin_small-business_<server>__<tool>`, while a tool from the owner's own connector is named `mcp__<Server>__<tool>`. Matching logic has to accept both forms.

4. **Read the text that the owner sees.** It should name the product and not the registration. The file's example is "Trello," never `small-business:trello`, and the same holds for HubSpot and `small-business:hubspot`.

5. **Inspect what is stored.** The `Connected tools` line in the business context keeps product names only. This prevents a later skill from inheriting a registration name.